# How to ask a Postgres database questions from a Python Agent SDK script

DBHub is an MCP (Model Context Protocol) server, published as the npm package `@bytebase/dbhub`, that gives a Claude Agent SDK agent access to Postgres. You send a question in plain language. The agent discovers the schema on its own, writes the SQL and returns the results.

**1. Create `dbhub.toml` next to your script.**

```toml
[[sources]]
id = "production"
dsn = "${DATABASE_URL}"

[[tools]]
name = "execute_sql"
source = "production"
readonly = true
```

Keep the last line. Unrestricted, the `execute_sql` tool runs any SQL that the agent produces, writes included. With `readonly = true`, DBHub rejects `INSERT`, `UPDATE`, `DELETE` and DDL statements, so your data stays unchanged even if the agent emits a write.

**2. Export the connection string.** DBHub fills in `${DATABASE_URL}` from the process environment when it loads the config, which keeps the connection string out of the file. Substitute your own database details:

```bash
export DATABASE_URL=postgresql://user:password@localhost:5432/mydb
```

**3. Register the server and allow its tool.** The arguments point DBHub at the config file, and `allowed_tools` grants permission for the tool `mcp__postgres__execute_sql`, whose name includes the server key `postgres`.

```python
import asyncio
from claude_agent_sdk import query, ClaudeAgentOptions, ResultMessage


async def main():
    options = ClaudeAgentOptions(
        mcp_servers={
            "postgres": {
                "command": "npx",
                "args": ["-y", "@bytebase/dbhub", "--config", "dbhub.toml"],
            }
        },
        allowed_tools=["mcp__postgres__execute_sql"],
    )

    async for message in query(
        prompt="How many users signed up last week? Break it down by day.",
        options=options,
    ):
        if isinstance(message, ResultMessage) and message.subtype == "success":
            print(message.result)


asyncio.run(main())
```

**4. Run the script** from the shell where you exported `DATABASE_URL`. The answer is printed when the successful result message arrives.